**My company accesses Claude through Microsoft Foundry. I've seen mention of two hosting options. Does that change which models get the higher output speed?**

It does. The higher-speed option is fast mode, which gives up to 2.5x higher output tokens per second at premium pricing. On Microsoft Foundry it is available in the Messages API, and the models split by host:

| Platform | Fast mode models |
| --- | --- |
| Microsoft Foundry (hosted on Azure) | Claude Opus 5.5 |
| Microsoft Foundry (hosted on Anthropic) | Claude Fable 5.2, Claude Mythos 5.2 |

Under either hosting option, fast mode has separate model IDs ending in `-fast`. Send requests to a deployment of the fast mode model and omit the `speed` parameter.